`anthropic.Transport` and `anthropic.ProxiesTypes` no longer exist in `anthropic` Python SDK 1.x, and `AsyncTransport` and `ProxiesDict` are gone from `anthropic._types`. These were re-exports, and their replacements come from `httpx2`, the `httpx` fork that 1.x uses. Transports are `httpx2.BaseTransport` and `httpx2.AsyncBaseTransport`. For proxies, use `httpx2.Proxy` or a proxy URL string.

```python
from httpx2 import AsyncBaseTransport, BaseTransport, Proxy
```